# Questions and answers: who learns what in Claude Desktop on 3P

These answers cover two features of Claude Desktop on third-party platforms (3P) in version 20.10192.0 or later: incognito chats, which an administrator allows with `incognitoChatsEnabled`, and the **Location metadata** switch in **Settings > Privacy**.

**Does an incognito chat hide my messages from the inference provider?**
No. An incognito chat stays out of your history and search, but the provider gets the same content that any chat sends.

**What about connectors?**
When Claude calls a connector during an incognito chat, that connector receives the call.

**Does the organization's telemetry record the chat?**
The organization's OpenTelemetry collector gets nothing about incognito chats.

**Does the app tell Claude where I am?**
It passes along your time zone so that Claude can handle your dates and times. Your city and region are not passed to Claude, with the **Location metadata** switch on or off.

**If the switch is off, is my time zone hidden everywhere?**
Not entirely. The app stops telling Claude the time zone, with one exception: Code sessions on an SSH host that you started before the switch changed. Separately, when a task (a conversation in the Claude tab where Claude has more tools than in a chat) or a Code session runs on your computer, Claude can still find the time zone by checking that computer's clock.